**Q: We're mid-move from QuickBooks to Xero and both are connected. I assume cash-flow-snapshot combines their totals, or maybe just prefers QuickBooks?**

Neither. The cash-flow-snapshot skill in Anthropic's Small Business plugin treats the five ledgers it supports, MYOB, NetSuite, QuickBooks, Xero and Zoho Books, as peers, so none of them ranks above the others. When two ledgers are connected, the skill tells Claude to ask which one is the source of record and to take totals from that one only. In your case Claude should ask you to choose between QuickBooks and Xero, and the ledger totals in the forecast would then come from the one you name.